**Why do I get such bland, one-size-fits-all answers when I ask an AI about my research? I'm also tired of re-explaining my project every session.**

Missing context is the likely cause. As Claude Academy's AI Fluency for Scientists (beta) course puts it, AIs lean toward generic answers unless they know something about your work. The course covers what an AI needs to know in order to be helpful, and it shows how to make that context carry over from one session to the next. By the end of that part, you have an AI that already knows your research, methods and goals, along with five experiments to try with it.